An analytics helper turns plain questions into SQL and shows the query forming on screen. To save time, it executes whatever text it has collected so far once it sees a semicolon. One busy afternoon the collected text ends halfway through a `WHERE` clause and the tool hangs.

The helper is built on Claude Managed Agents live previews, where `event_delta` events deliver pieces of assistant text during generation. Previews are best effort: under load the server may shed deltas, so accumulated text must never count as the final message. The buffered `agent.message` arrives complete even when shedding happened.

Use the preview for display only. When the `agent.message` with the matching `id` arrives, discard the preview, then render and execute from the message's content. If the turn errors or is interrupted, that message may never come, so close the preview on `span.model_request_end` and run nothing.